An economics freshman keeps staring at the fixed graphs in his textbook and cannot picture what happens to prices when one number changes. On Solvely.ai's learning platform, Claude Sonnet generates real-time interactive visualizations, which turn abstract concepts into something a student can work with directly. The student can manipulate variables in the visualization. For example, he can change input values and watch supply-demand curves shift in response. Anthropic's case study on Solvely describes this as a more effective learning experience than a static textbook. For this student, the practical step is to adjust the inputs himself and see how the curves move, instead of working from a single printed graph.